**I keep hearing Spara described as a startup tool. Is it meant only for small, fast-growing companies?**

No, Spara claims a wider audience than that. In its Claude Marketplace plugin listing, Spara calls itself "the platform for agent-led growth" and addresses GTM (go-to-market) teams "from high-growth startups to the Fortune 500." Startups are one end of the range and very large companies are the other. Spara's pitch is the same for both: by its account, these teams win more revenue by putting AI agents to work across the full sales cycle, while their sales reps stay focused on the deals that need them. The revenue result is Spara's own claim about its product.